Adding your own expiry or archival rule breaks an Amazon S3 bucket that serves as customer-owned storage in the Enterprise Frontier Safeguards (EFS) beta, and enabling S3 Object Lock does the same. After either change, the bucket stops passing **Test setup** and the check that Anthropic runs once a day. To change the lifecycle rules, use only the `ReviewExpiryDays` setting.